**Customer tickets and a record-changing tool**

A support agent on Claude Managed Agents (beta) reads tickets written by outside customers and also has a tool that updates order records. If you treat those tickets as untrusted input, the update tool counts among the powerful ones, alongside tools that run commands or write files. For an agent in this position, the value none of those tools should carry in `permission_policy` is `always_allow`.